Labels like `[CA-specific]`, `[NY-specific]` and `[UBE/majority]` tell a bar student which body of rules a practice question draws on, UBE standing for the Uniform Bar Exam. Claude is told to attach them to every question when a session mixes majority and state rules. The same instruction limits questions to subjects that the student's exam actually tests and tilts them toward the student's weak areas. It belongs to `bar-prep-questions`, a skill in the law-student plugin of Anthropic's claude-for-legal repository.